Luis, a front-end developer, works in Claude Code's fullscreen mode and often has Claude start a development server in the background. Now and then, after quitting, he found the server still alive and holding its port, so he made a habit of hunting down leftover processes by hand.

Claude Code 2.1.300 (October 14, 2026) changed what happens on exit. Background commands are asked to stop, and any still running 1.5 seconds later are force-killed. Before that release, background commands in fullscreen mode could be left running after exit, which matches what Luis saw.

He can run `claude --version` to confirm he has 2.1.300 or later. He should also keep the timing in mind: a background command that needs more than 1.5 seconds to shut down after the stop request will be killed.